### Fields on `span.model_request_end`

*Writing a type for this Claude Managed Agents event. Anything besides the token counts?*

Yes, five more fields sit next to `model_usage`: `id`, `type`, `processed_at`, `is_error` and `model_request_start_id`. Type `is_error` as a boolean. `model_request_start_id` holds an event ID such as `"sevt_123"`, separate from the event's own `id`. A complete example:

```json
{
  "type": "span.model_request_end",
  "id": "sevt_456",
  "is_error": false,
  "model_request_start_id": "sevt_123",
  "model_usage": {
    "cache_creation_input_tokens": 0,
    "cache_read_input_tokens": 6656,
    "input_tokens": 3571,
    "output_tokens": 727
  },
  "processed_at": "2026-04-07T04:11:32.189Z"
}
```

Here `processed_at` is a timestamp string, and `model_usage` is the nested object used for cost tracking and efficiency analysis.